Sending logs into Datadog needs a different host from the usual REST API calls. Where ordinary requests go to an `api.` host, log intake goes to `http-intake.logs.${DD_SITE}`, with the organization's Datadog site filled in for `${DD_SITE}`. The ingestion endpoint that follows this rule is `POST /api/v2/logs`, as listed in the endpoint reference of the datadog-api skill in Anthropic's claude-tag-plugins repository.